**Q: Why does the name "github" show up twice when people create an MCP-connected agent in Go? Looks redundant to me.**

The repeated name is the link between two separate parts of `anthropic.BetaAgentNewParams` in Claude Managed Agents (beta). `MCPServers` declares the server, giving it a `Name` and a `URL`. The `Tools` entry that sets `OfMCPToolset` adds that server's tools to the agent and points back to the declaration through `MCPServerName`.

```go
MCPServers: []anthropic.BetaManagedAgentsURLMCPServerParams{{
    Name: "github",
    URL:  "https://api.githubcopilot.com/mcp/",
}},
Tools: []anthropic.BetaAgentNewParamsToolUnion{
    {OfMCPToolset: &anthropic.BetaManagedAgentsMCPToolsetParams{
        MCPServerName: "github",
    }},
},
```

Write both pieces in your `client.Beta.Agents.New` call and keep the two strings the same. If you rename the server in the declaration, update `MCPServerName` to match. Neither piece takes credentials, which belong in a vault attached to the session.